**Q: I want Claude to read webpages through the browser tool but not fill in form fields. Do I declare `read_page` and friends one by one and leave out the ones I dislike?**

No, the browser use tool is declared as a single toolset entry, and it has no `name`:

```json
{
  "tools": [{ "type": "browser_toolset_20260801" }]
}
```

That entry brings in its member tools, the individual page-aware operations Claude can call. They include `read_page`, `find`, `form_input` and `get_page_text`. To remove one, such as `form_input`, turn it off through the entry's `configs` field. Claude can also click and type alongside these member tools. The computer use toolset follows the same convention of no `name` and a `configs` field.